The acceptance test for a theater company's chargeback sheet says that the per-production totals must add up to all Claude spend for the month. Each claude.ai project carries a production code, yet the sum falls short.

The test asks more than project tags provide. A project tag is a label, such as `cost_code` set to `CC-4410`, that a Claude Enterprise organization puts on a claude.ai project; the Admin API for it is in beta for eligible organizations. Some usage has no project. A project's tags count only for usage inside that project, and only in some Claude products, which the Claude Help Center article "Track spend by cost code with project tags" covers.

The developer should add a line to the sheet for spend that no project tag classifies, and agree with finance on how to allocate it. Usage from before a tag was set doesn't count under that tag either.